Claude Fable 5.2 is sensitive to what a prompt says about code ownership. Anthropic tested the model on small coding tasks with prompts that said nothing about who owns the code. Under those prompts, the model tended to add to the structure that already existed, and it tended to report nearby problems instead of fixing them. Developers who carry coding prompts over to Claude Fable 5.2 should check whether those prompts say who owns the code.